An empty list, five entries, or a duplicate such as `["cyber", "cyber"]` each make a confirmed finding invalid when your team answers a Safety Case (an investigation request) in Enterprise Frontier Safeguards (beta). The allowed range is one to four distinct categories that a Safety Case can hold. Choose them from the categories on the case itself, with `other` as the fallback if nothing matches. These limits govern `policy_categories` in a response file whenever `determination` is `violation`, as in this fragment:

```json
"determination": "violation",
"policy_categories": ["other"]
```